Treating arithmetic input as though it were generic can produce a bound stated "for all Dirichlet series with property P" that, once specialized to ζ, would prove Lindelöf. An implication like that points to an error in the proof. The math-olympiad plugin from Anthropic's claude-plugins-official repository gives this case in `verifier_patterns.md` as the kind of mistake caught by Pattern 4, the check that asks whether a claimed theorem would prove a famous open problem.